An engineering lead at a security company has a large body of source code that is hard to find things in. He has heard of AI summarizing threats for customers and asks whether a peer company also uses it on its own software. Stairwell does. Anthropic's case study calls this use Code Intelligence: Stairwell's team relies on Claude for internal code generation and for codebase search. The case study credits Claude's large context window, the amount of text the model can take in at once, with letting the team search and understand its extensive codebase more effectively. Code Intelligence is one of three uses listed for Stairwell, beside Threat Analysis and Security Reporting.